A recipe-scaling app's developer is testing against a stub server and assumes the HTTP status alone decides whether the Anthropic Rust SDK tries a Claude request again. Their stub returns a 500 along with `x-should-retry: false`, and the client makes just one attempt.

That is the intended behavior of the SDK, which is in beta. Whenever a response includes an `x-should-retry` header set to `true` or `false`, the SDK obeys the header and sets the status code aside. A 5xx error would normally be retried, but `false` overrides that.

The pause between attempts has its own rule. If the response has a `retry-after` header, the SDK waits for the time it gives. Without one, it uses a short exponential backoff, meaning a wait that grows with each attempt. By default, a request gets up to two retries.